Fast mode and fallback interact on Claude Platform. Fallback is the feature in which another model takes over a refused Claude API request, and defined rules determine which speed a fallback attempt runs at. The guidance on what to set is given separately for each way of falling back, so the settings to check are the ones for the way an application uses.